A Claude Code cloud session is a Claude Code session that runs on cloud infrastructure instead of on your own machine, working with code from your GitHub repositories. It is the better pick over a local session when a task is well defined and its requirements are clear. Two conditions mark such a task: you can describe exactly what needs to be done, and you don't expect to steer Claude partway through. In that case you start the work, leave, and come back once it is complete.